**Q: I have a Claude Managed Agents definition that I wrote for the Claude API. I assumed Amazon Bedrock would take the same multiagent config, advisor included. Will it?**

```json
{
  "multiagent": { "type": "multiagent_20261001" }
}
```

No. Multiagent orchestration is available in beta on Amazon Bedrock, but in a narrower form. On Bedrock, `coordinator` is the only value that the `type` of an agent's `multiagent` block accepts, so the `multiagent_20261001` type in your snippet is not available there.

The advisor does not carry over either. An advisor is a model that the session's primary thread consults mid-turn for guidance, and advisor models are not available on Bedrock. A Bedrock deployment needs to use the `coordinator` type and be designed without advisor consultations.